**Q: Half our product runs on the Claude Agent SDK and half makes its own Messages API calls. Which half has to worry about the Claude Fable 5.2 prefix check?**

The half that makes its own calls. The prefix check on Claude Fable 5.2 returns a 400 error when you change `system`, `tools` or earlier messages mid-conversation and then send thinking blocks back. If the Claude Agent SDK manages the conversation history, nothing changes for you. The same holds for Claude Code, claude.ai and Claude Managed Agents.

Where your own code builds the `messages` array, review what it does between one request and the next. Look for anything that alters the system prompt, the tool definitions or the history, since those are the changes that invalidate the thinking following them.